A consultant advising a home-goods retailer is comparing ways to work with Facebook and Instagram ads through Claude. He already knows that one option can create campaigns and handle uploads, and now he wants to see what else appears in its tool list.

Beyond its creation and upload tools, Lena, the Claude marketplace plugin by Extuitive, lists these:

```
get_meta_insights
get_meta_actions
get_meta_ad_config
get_meta_ad_identities
get_meta_audience
list_meta_audiences
list_meta_objects
list_ad_accounts
list_organization_members
describe_creative
get_brand_research
contact_support
```

Several names echo what the listing describes in prose. It says that Lena reads performance figures live from Meta Insights, lists campaigns, ad sets and ads, manages audiences, and checks ad identities and account setup without opening Ads Manager. The listing gives the tools by name only.